The platform baseline in the Zoom plugin's React Native Video SDK setup guide lists three requirements. The developer configures the Android and iOS native prerequisites described in the package docs, ensures that React Native and the toolchain are compatible with the version of the wrapper package (`@zoom/react-native-videosdk`), and implements a backend endpoint for signing JWTs (JSON Web Tokens) before session join. The Zoom plugin is partner-built and lives in Anthropic's knowledge-work-plugins GitHub repository.